`workspace_member_spend_limit_updated` is an activity in the Compliance API feed (`GET /v1/compliance/activities`) that records an update to the amount of a per-member Claude Code spend limit. Its optional `new_limit_usd` field holds the new threshold. The unit is USD cents rather than dollars, even though the field name ends in `_usd`, so a value of 5000 means $50. The activity also has optional `account_id`, `spend_limit_id` and `workspace_id` fields.